**Am I right that the Zoom Meeting SDK and Video SDK differ on video subscription but handle share subscription the same way?**

Yes, that matches the comparison in the Zoom plugin's singleton hierarchy guide for the Windows Video SDK (anthropics/knowledge-work-plugins). For video, the Meeting SDK uses per-user renderers, while the Video SDK uses a per-user Canvas or Pipe: the Canvas lets the SDK draw the video, and the Pipe delivers raw frames. For shared content, the guide gives both SDKs the same entry: subscription goes through the `IZoomVideoSDKShareAction` object supplied by the callback. The guide also notes a difference in how deep the object trees go, with 4 levels at most in the Meeting SDK and 5 levels at most in the Video SDK.